**Questions and answers about reg-gap-analysis results**

The reg-gap-analysis skill in Anthropic's ai-governance-legal plugin instructs Claude on comparing a new AI regulation with a company's governance practices. These questions concern what a reviewing attorney can expect to receive.

*What does a finished analysis look like?*
It is a remediation plan in four categories: must-do items, should-do items, points where the company is already compliant, and accepted gaps. The skill has the plan saved for the file as a markdown document carrying a date.

*Does every regulation produce such a plan?*
No. When a law plainly falls outside the company's situation, Claude is told to answer briefly and stop: "Doesn't apply. Here's why: [reason]. No action needed." The grounds listed are a wrong jurisdiction, falling below a threshold, a wrong sector, or exclusion through the builder/deployer distinction, which separates those who develop AI systems from those who use them. The skill's principle is that scoping precedes gap analysis, so an inapplicable law is never analyzed for gaps.

*Which obligations and risk tiers does the underlying research cover?*
For each regime, Claude is to determine how tiers are drawn among prohibited, high-risk, limited-risk and minimal. The substantive obligations examined include transparency, documentation, human oversight, bias testing, registration, incident reporting and vendor flow-down.

*Is enforcement considered?*
Yes. The research identifies which regulator enforces the regime, what penalties apply, and whether any private right of action exists.

*What happens when the law is unclear?*
The skill directs Claude to state real ambiguity openly instead of smoothing it over, so that a legal team can tell firm ground from a judgment call.